Notion's Claude Managed Agents workflow begins when a team creates a task and moves it to "ready to start." At that point Notion invokes a Claude session. Claude picks up context from connected pages, design systems, API docs and product requirements documents, and then gets to work on the task, as Anthropic's case study of Notion describes.